**A system prompt that describes every tool twice**

The team behind a restaurant booking agent wrote a paragraph in the system prompt for each of its tools: one explaining the availability check, another the reservation call, a third the cancellation call. The same tools are also declared in the request's `tools` list, each with its schema.

On the Claude API those paragraphs should be deleted. Tool schemas already render into the request, so the model receives the definitions without any recap. Prose that restates them only inflates the prompt prefix, the leading part of the input sent with each call.

The fix needs no new feature: remove the recap text from `system` and leave `tools` as it is. Since editing `system` restarts the prompt cache for a conversation already in flight, the team should apply the shorter prompt to new conversations only, where their application allows that.